Marcus supports a remote engineering team and often needs to know which organization settings reached a particular person's Claude Code session. Asking people to paste their configuration is slow.

Setting `OTEL_LOG_MANAGED_SETTINGS=1` adds that view to telemetry in Claude Code v2.1.274 or later. The variable works in the `env` block of managed settings, user settings, or `--settings`, or in the launch environment, but not in project or local settings. The `claude_code.managed_settings_resolved` OpenTelemetry event then includes `managed_settings.settings`, a JSON string showing the names and shape of the resolved managed settings with values redacted:

```json
{"apiKeyHelper":"[REDACTED]","env":{"HTTPS_PROXY":"[REDACTED]","CLAUDE_CODE_ENABLE_TELEMETRY":"[REDACTED]"},"permissions":{"deny":["Read([REDACTED])"]}}
```

Claude Code builds the string from its settings schema, so a key the schema doesn't declare is left out. Marcus won't find the attribute on `refused` events, which are sent when a policy stops a session.